**How code review is organized in the Anthropic TypeScript SDK**

The GitHub repository anthropics/anthropic-sdk-typescript, home of the `@anthropic-ai/sdk` package for the Claude API, keeps its code review instructions in a file named REVIEW.md. The instructions fall into two lists. One names the findings that a reviewer reports as Important, alongside functional bugs, and the other names what a reviewer should not report.

Authorship of the file is divided. A generator writes all of it except the part headed "This repository's own rules", which holds the rules for reviewing the repository's hand-written code. A change anywhere else in REVIEW.md belongs in the generator.

Several Important findings measure a pull request (PR) against what has been written down. When a change violates the repository's `CLAUDE.md`, the reviewer reports it and quotes the rule. A new public name, parameter or option is reported if the PR description does not list it. So is a behavior change that still applies when the PR's feature is switched off.

Another group concerns how SDK code treats requests and unfamiliar data. Copying onto the client a validation that the API already does is Important. The same goes for code that validates, reorders, defaults or drops part of a request the caller built, and for code that fails on an enum member, union variant or field that this version of the SDK does not know.

Comments are reviewed as well. REVIEW.md marks two kinds as Important: a comment that restates the code, and a comment that runs past three lines on a symbol that is not public.